The `renderPreview()` example in the design-playground template (playground skill, Playground plugin, anthropics/claude-plugins-official) sets the preview element's shadow conditionally. When `state.shadow` is true, `el.style.boxShadow` is built from `state.shadowY`, `state.shadowBlur` and `state.shadowOpacity` as a black `rgba` shadow. When it is not, the value is `'none'`.

```javascript
function renderPreview() {
  const el = document.getElementById('preview');
  el.style.borderRadius = state.radius + 'px';
  el.style.padding = state.padding + 'px';
  el.style.boxShadow = state.shadow
    ? `0 ${state.shadowY}px ${state.shadowBlur}px rgba(0,0,0,${state.shadowOpacity})`
    : 'none';
}
```